**Customer-managed key alongside customer-owned storage**

A customer-managed key isn't a requirement for a workspace that keeps its Sealed Safety Data in your own bucket under Enterprise Frontier Safeguards (EFS, in beta). Anthropic does strongly recommend one for such a workspace. The bucket already has its own KMS key, so the question to settle before deciding is what a customer-managed key adds beyond that one.